There is no API token to supply when connecting Claude Code to TRES Finance through the TRES Finance plugin. The first time its bundled MCP connector is enabled, the user signs in to a TRES Finance account in a browser window that opens, and OAuth handles authentication automatically. The policy at https://tres.finance/privacy-policy/, which is TRES Finance's privacy policy, governs the data exchanged with the connector.